**Q: We need each session to run one particular version of our agent. Can the Go SDK do that?**

It can. In Claude Managed Agents (beta), the `Agent` field of `anthropic.BetaSessionNewParams` is a union, `anthropic.BetaSessionNewParamsAgentUnion`. Its `OfString` variant takes the agent ID alone; when you need a specific version, use the typed variant `OfBetaManagedAgentsAgent`, which carries both the ID and the version:

```go
Agent: anthropic.BetaSessionNewParamsAgentUnion{
    OfBetaManagedAgentsAgent: &anthropic.BetaManagedAgentsAgentParams{
        ID:      agent.ID,
        Version: anthropic.Int(agent.Version),
    },
},
```

Here `agent` is the value returned by `client.Beta.Agents.New`, and its `Version` is wrapped with `anthropic.Int`. Check your SDK release before copying this: in Go SDK 2.16.0 and earlier, the field has a plural name, `OfBetaManagedAgentsAgents`.